The `/stream` suffix on a session's events path selects StreamEvents in the Claude Managed Agents beta. StreamEvents delivers the session's events over SSE (server-sent events), as the streaming alternative to polling ListEvents.

```
GET  /v1/sessions/{session_id}/events/stream    StreamEvents (SSE)
GET  /v1/sessions/{session_id}/events           ListEvents (polling, paginated)
POST /v1/sessions/{session_id}/events           SendEvents
```

The two `GET` endpoints are for reading. Input travels in the opposite direction through SendEvents, which carries user messages and tool results into the session.